**Having a directory reviewed for security issues by delegation**

A developer who wants part of a codebase examined for security problems can have Claude Code hand that review off and then relay the results. The request needs three ingredients: the instruction to delegate, the path to review, and a call for a report. All three appear in `use a subagent to review src/api/ for security issues and report what it finds`. The helper that receives the delegated review in Claude Code is called a subagent.